**Setup-issued server certificate: who renews it and what expires**

A setup-issued server certificate for a Claude Enterprise MCP tunnel on Docker Compose is renewed about every 60 days, and only by the first host, the one set up first. Added hosts hold copies, and requests fail when a copy expires. Set an alert on the certificate expiry date of each host. The arrangement differs when you issue the certificate yourself: then you renew it on each host.